**Q: Could someone show the Python calls for setting up Claude Managed Agents memory with a starter document already in it?**

It takes two calls against the beta memory store API. The first creates the store, a collection of text documents the agent keeps across sessions. The second is optional and adds one memory at a path before any agent has run:

```python
store = client.beta.memory_stores.create(
    name="User Preferences",
    description="Per-user preferences and project context.",
)

client.beta.memory_stores.memories.create(
    store.id,
    path="/formatting_standards.md",
    content="All reports use GAAP formatting. Dates are ISO-8601...",
)
```

Note that `store.id` goes in as the first argument of the second call. Keep the seeded `content` within the per-memory cap of 100 kB, which is about 25k tokens.